**`issuer_url` must equal the account's STS issuer URL**

`issuer_url` is the field of a federation issuer that records which token issuer was registered for Claude API Workload Identity Federation. On the AWS STS path, it has to match the AWS account's STS issuer URL exactly. That URL has the form `https://<uuid>.tokens.sts.global.api.aws` and is unique to the account. A difference between the two is an `iss` mismatch, which is the most common AWS-side cause of a failed token exchange.